**Does every 429 from the Plugins API mean I exceeded a requests-per-minute limit? Should I branch on the cause?**

Not every one, and you don't need to branch. Apart from its per-minute limits, the Plugins API for Claude Enterprise can return `429` in two more situations:

- An upload, a change of the served version (the version members get), or a marketplace validation can return `429` with `retry-after` when the service briefly has no capacity for another one.
- An upload returns `429` when your organization has exceeded its content-scan rate.

So a rollback can be turned away on a quiet day with hardly any traffic from you. One handler covers all of these cases: wait for the number of seconds in `retry-after`, then retry the request.